Hallucination detection, content filtering, compliance validation and redacting personally identifiable information (PII) are all reasons to intercept requests and responses as they pass through a Model Context Protocol (MCP) pipeline. Requirements for these use cases are being collected, and they may feed later specification work on middleware patterns. The exploration takes place in the MCP Enterprise Interest Group under the topic Interceptors and Middleware.